A film-festival programmer keeps a Makefile that attaches submission synopses to a Claude session. One target runs `ant beta:sessions:resources add` with `--type file`. He is about to install version 2.0.0 of the `ant` CLI, which uses API version `2026-10-21`. He has heard that single-choice types disappear in this version, so he plans to edit the target first.

The edit is unnecessary. On the beta command `ant beta:sessions:resources add`, `--type` can only ever be `file`, so CLI v2 sends that value by itself and treats the flag as optional. A command that still spells out `--type file` continues to work.

He can leave the Makefile untouched, or leave the flag out of any new target that he writes. This is the one CLI flag affected by the change that turns one-value enums into constants.